**How an international-expansion session starts in the employment-legal plugin**

These are the opening steps that the international-expansion skill, part of the employment-legal plugin in Anthropic's claude-for-legal repository, sets out for Claude.

1. **Loading.** Users do not call the skill themselves. The /expansion-kickoff and /expansion-update commands load it, and its frontmatter (the header of the skill file) contains:

```
name: international-expansion
user-invocable: false
```

2. **Matter check.** Matter workspaces are disabled by default for in-house users, in which case practice-level context applies. When they are enabled and no matter is active, Claude is to ask the user to run `/employment-legal:matter-workspace switch <slug>` or say `practice-level`. Outputs for a matter are written to `~/.claude/plugins/config/claude-for-legal/employment-legal/matters/<matter-slug>/`. Files from another matter are never to be read unless `Cross-matter context` is `on`.

3. **Context.** Claude is told to read `~/.claude/plugins/config/claude-for-legal/employment-legal/CLAUDE.md` for the jurisdictional footprint, the escalation table and any existing expansion notes. The `## Outputs` section of the same file supplies the work-product header to prepend, which differs by user role.

4. **Intake.** Step 1 of the workflow has Claude put every question in a single block and wait for responses before going on. The questions fall into three groups:
   - *The expansion:* the country, the roles, the hires planned in the next 12 months, and when the first person must start.
   - *Current state:* whether a local legal entity exists, whether an EOR (employer of record) provider has been used or is being considered, whether tax or finance is involved, and whether the company has outside employment counsel in the country.
   - *Strategic context:* whether this is a long-term commitment or a market test, and which executive sponsor makes the structure decision.